Rome2Rio, a plugin in the Claude marketplace, returns door-to-door route options, its listing says. Those options come with travel times, connections and estimated prices, so the prices shown are described as estimates. Schedules and ticket details are a conditional addition: the listing states that Rome2Rio shows them "when available," which it presents as a way for users to plan with confidence.